To find the Managed Agents (beta) deployments created within a certain period, set a lower bound, an upper bound or both on the Claude API's `GET /v1/deployments` request. Each bound is an optional date-time string and includes its own boundary, so a deployment created at exactly `2026-03-15T10:00:00Z` matches a lower bound of that same time. The earliest creation time goes in `created_at[gte]`, and the latest goes in `created_at[lte]`.

```
GET /v1/deployments?created_at[gte]=2026-03-15T10:00:00Z
```